A production planner at a furniture factory keeps job records in an older program that the company has used for years. He would like Claude to draw on those records, but the program is not Autodesk Fusion, Infor, Microsoft 365, or Oracle NetSuite, the four systems that the Claude for Manufacturing plugin has connectors for.

Anthropic describes a way to handle this case. When a system has no connector, the user saves regular exports from it to Microsoft 365, and Claude works from those files. Microsoft 365 is one of the plugin's four connectors, so the exports end up in a connected system.

For the planner, the job is to export the records from the older program and save them to Microsoft 365 on a regular basis. Claude for Manufacturing is available on Team and Enterprise plans.